**A tool call that our policy denies got executed anyway by our SDK worker on a self-hosted Claude Managed Agents server. Where should I look first?**

At the SDK version the worker was built on. A worker built on an earlier version runs every tool call as soon as it arrives. It doesn't pause for approval, and a policy's denial doesn't stop it, which matches what you saw.

Rebuild on the latest SDK version. That version's worker holds a tool call that needs approval until the approval comes, and it never runs a call that a policy denies. Treat the latest version as a requirement for any production SDK worker that serves a self-hosted Claude Managed Agents server, and check older workers that you carried over from the hosted service too.